**A contractor just finished up with us. What do I need to clean out of the Claude apps gateway's spend data, and what goes away by itself?**

Delete any per-user spend cap you set for them, because configured caps stay in the `spend_limits` table until they're removed via the API. Use the gateway's admin API with the cap's ID:

```
DELETE /v1/organizations/spend_limits/{id}
```

Their spend and identity rows age out on the gateway's retention windows, which an hourly sweep enforces. Spend counters follow `admin.spend_retention_months`, 13 by default. Identity data follows `admin.identity_retention_days`, 90 by default, counted from last activity for `principal_emails` and, from gateway v2.1.317, from each row's day for `principal_groups`.